# Five mistaken assumptions about Claude API request settings

**"The beta header unlocks any computer use version."** It doesn't. If the model doesn't accept a given computer use tool version, the request fails with a 400 even when that version's beta header is present. Send the computer use toolset on a model that supports it, or the earlier tool version listed for your model and platform when one exists.

**"I have to disable thinking to keep it out of the response."** Claude models whose thinking is always on leave the thinking text out by default. Nothing needs to be turned off to hide it.

**"With `between_tools`, no thinking blocks come back."** On Claude Sonnet 5.5, `thinking: {"type": "between_tools"}` stops the model from thinking before it responds. The brief updates that Claude Sonnet 5.5 writes between tool calls still arrive as thinking blocks.

**"The error says 'enable thinking', so I should send `enabled`."** Some models restrict effort while thinking is off, and their errors end with "or enable thinking". Those same models reject `"enabled"`. To use `xhigh` or `max`, or to change effort from turn to turn, drop the `thinking` field or send:

```json
{"thinking": {"type": "adaptive"}}
```

**"Counting tokens accepts any `tool_choice`."** Models that lack forced tool use refuse `{"type": "any"}` and `{"type": "tool", "name": "..."}` on the token counting endpoint too. The 400 `invalid_request_error` reads `tool_choice: type "tool" and "any" are not supported for this model.` Those models take `auto`, which applies when you set nothing, and `none`.